**Can I migrate off `coordinator` in stages? Say, switch the type today and port the agent list and advisor tomorrow?**

Do it in one call. In Claude Managed Agents (beta), changing the `multiagent` type replaces the entire block, and any member you omit takes its default. Send everything in a single `agents.update()`: the `multiagent_20261001` type, the old `agents` entries moved to `subagents.predefined_agents` in the same entry forms, and any advisor entry rewritten as the separate `advisor` member. In Python:

```python
multiagent = {
    "type": "multiagent_20261001",
    "subagents": {
        "type": "enabled",
        "predefined_agents": [reviewer.id, {"type": "self"}],
        "inline_agents": {"type": "disabled"},
    },
    "advisor": {"type": "enabled", "model": advisor_model},
    "workflows": {"type": "disabled"},
}
```

Mind the defaults: workflows and inline agents are both on unless you disable them, as this example does. Amazon Bedrock takes only `coordinator`, so agents there stay as they are.